**Q: Apart from the code map, what information is on screen while `claude-security --tui` is scanning?**

The full-screen view of the Claude Security plugin's scan has several parts. The top line gives the repository, the branch, the sandbox state and the time since the start. The stages are listed as Setup, Inventory, Sweep, Research, Panel and Report, with the running one highlighted.

Panels cover agents, components, verifier votes, the scan target and the narration, which is a log of what the scan does. At the end, the findings show first. Counts report files and lines read, agents, tokens, leads and candidates, as many as fit. The bottom shows the status, the narration's last line and the keys that currently work.